Seeing each outgoing Claude API request in a trace depends on a step taken by the Go application itself, which is registering a tracer provider. After that registration, the Anthropic Go SDK emits a span for every request it sends, such as one made by `client.Messages.New()`. The feature behind this is the SDK's support for OpenTelemetry tracing.